Lucia drafts test questions for a tool that lets an AI model search her city's transit records. One asks how many delays occurred today; another depends on the previous question's result.

Both would fail the requirements in Anthropic's mcp-builder skill, from the anthropics/skills GitHub repository, which guides building and evaluating MCP (Model Context Protocol) servers that give LLMs tools for external services. Each evaluation question must be:

- independent, not relying on other questions
- read-only, needing only non-destructive operations
- complex, requiring multiple tool calls and deep exploration
- realistic, based on real use cases humans would care about
- verifiable, with a single clear answer checkable by string comparison
- stable, with an answer that won't change over time

The question about today's delays is not stable, and the follow-up is not independent.